A tech lead on a mobile team, Kenji, committed a settings file to the app's repository so that the team's checking add-on would run ahead of everyone's personal ones in Claude Code. Nothing changed for anyone who pulled it.

The keys he used, `prependPlugins` and `appendPlugins`, order mods (plugins that run code inside Claude Code) before or after users' mods. Claude Code ignores both in a repository's settings file, so an administrator has to set them in managed settings.

Even there, Claude Code skips an id whose plugin doesn't count as the organization's mod. For a mod in a directory on the machine, managed `enabledPlugins` must set the plugin to `true`, managed settings must name its marketplace directory by absolute path, and the marketplace must list the plugin by a relative path. A remote marketplace's mod, on v2.1.324 or later, needs `enabledPlugins`, `extraKnownMarketplaces`, and its id in one of the two lists.